Sums, filtered counts and group-bys over a large table went badly when the table sat inside the prompt: Claude Sonnet 5 got only 7 of Anthropic's 25 questions right, and that run cost $5.01. The same model scored 25 of 25 for $0.40 once it could query the data with code. On Claude Platform, the way to get that second setup is to upload the table through the Files API and enable code execution.